# Code review: a shell script that wraps the MCP Inspector

The submitted script starts the MCP Inspector, the tool for connecting to Model Context Protocol servers, in three ways:

```bash
mcp-inspector --cli --tui --config ./mcp.json                        # line 1
mcp-inspector --tui --catalog ./mine.json --config ./mcp.json \
  --server weather                                                   # line 2
mcp-inspector --config ./mcp.json --skill-catalog-max-skills 20      # line 3
```

**Line 1.** Two mode flags cannot be combined. The launcher fails with `Specify at most one of --web, --cli, or --tui.` Keep one of them, and remember that removing both selects `--web`.

**Line 2, file flags.** `--catalog` (writable list) and `--config` (read-only file) are mutually exclusive, and web, CLI, and TUI all reject the pair. Moving to another client will not help, since each flag means the same thing everywhere. Neither can be paired with an ad-hoc target such as a positional command.

**Line 2, `--server`.** The TUI does not define this flag and reports an unknown option, because servers are chosen interactively there. The web client would accept it, ignore it with a note, and list all servers. Only the CLI selects the named server.

**Line 3.** No mode flag means the web client, which lacks this option. `--skill-catalog-max-skills <n>` and `--skill-catalog-max-bytes <n>` cap the number of skills and the bytes read in a skills verification run. They exist in the CLI and TUI only and override the file's `skillCatalogMaxSkills` and `skillCatalogMaxBytes`.

Suggested replacement:

```bash
mcp-inspector --cli --config ./mcp.json --server weather --method tools/list
mcp-inspector --tui --config ./mcp.json --skill-catalog-max-skills 20
```

If the script later has to configure a stdio server process, `--cwd <path>` (working directory) and the repeatable `-e <KEY=VALUE>` (environment variables) are portable choices, as all three clients accept them.